The example spec.md in Claude Academy's AI-native SDLC playbook, a requirements and design spec for claims status self-service at an insurer, opens with a header giving the intent.md it came from, its status and the skills applied. Five headings follow:

```markdown
## Requirements
## Design
## How each constraint in the intent is met
## Open questions from the intent
## Areas of concern
```

Every area of concern names an owner. The requirements carry numbers, R1, R2 and onward, so that the plan and the review can cite them.